**CLI sign-in and Workload Identity Federation as credential sources**

CLI sign-in and Workload Identity Federation are two places where the Anthropic C# SDK client can find a credential on its own. With either in place, the developer does not have to set the `ApiKey` or `AuthToken` property on `AnthropicClient`. Some credential is always needed, though: a call to the Claude API that has none gets a 401 error back.